Getting an org, its metrics or an app, and creating or deleting groups, each correspond to a tool name in a mobile release integration for AI agents. The group tools are `create_user_group` and `delete_group`, while the three retrieval tools are `get_app`, `get_org_metrics` and `get_org`. All five ship in the Runway (runway.team) connector for Claude.